A developer for a real estate agency can list an agent's Zoom meetings without trouble, but creating one fails with the number 4711.

```javascript
// Token has: meeting:read
// API requires: meeting:write
await axios.post('https://api.zoom.us/v2/users/me/meetings', {...}, {
  headers: { Authorization: `Bearer ${token}` }
});
// Error 4711: Insufficient scope
```

The Zoom plugin's OAuth skill, in Anthropic's knowledge-work-plugins repository, calls error 4711 a scope mismatch: the token's scopes, its granted permissions, don't include the scope the API endpoint requires. Here the token has `meeting:read` while the POST needs `meeting:write`.

The fix depends on the app type. For S2S or Chatbot apps, she adds the required scope in Zoom Marketplace. For User OAuth or Device Flow, she requests it in the authorization URL. After that, the user has to re-authorize to grant the new scopes.